A single sign-on token is the credential for pausing an agent on a self-hosted Claude Managed Agents server, and it must belong to an administrator or to the agent's creator. The server API key can take its place in two situations: the server has no single sign-on, or you can't get a token. That fallback isn't guaranteed to work, because the server's single sign-on settings can refuse the key.